**Q: I saw something called Automox in the Claude marketplace. What is it, exactly?**

It is the official Automox MCP server, packaged as a Claude Desktop Extension. MCP, the Model Context Protocol, is how a server offers tools and resources for Claude to use. This particular server connects Claude to your Automox environment, so that you can talk to your Automox console in natural language. The marketplace listing names three things that you manage this way: devices, patches and policies. Its tagline puts it briefly: "Talk to your Automox console in natural language. Manage devices, patches, and policies."